Dmitri built a dashboard that shows a green light whenever a customer's bucket reads as active for Claude on Google Cloud's Agent Platform. He wonders whether green could hide a problem that appeared after setup.

It can. His data comes from the Claude API's beta endpoint `GET /v1/user_profiles/{user_profile_id}/providers/google/data_controls`, which requires `google-managed-data-controls-2026-09-01` in the `anthropic-beta` header. In these Google-managed data controls, a region whose customer-owned storage status is `active` has a Cloud Storage bucket that passed verification and is applied. The same status object also carries `failed_checks`, which lists the checks that the latest reported daily verification failed. The array is empty when that verification passed.

An `active` region can therefore still report failed checks. Dmitri should show green only when `type` is `active` and `failed_checks` is empty, and otherwise display each check's `message`, which says what failed.